**How to limit Claude Tag to PHI-free Slack channels**

This procedure is for an Owner at a healthcare organization who wants Claude Tag, the Claude app for Slack, active only in channels approved as free of protected health information (PHI). It needs the Enterprise plan. All the settings are at `claude.ai/admin-settings/claude-tag`; workspace and channel settings sit on the **Channels** tab under **Claude's access**.

1. **Make off the default.** Open **Claude's access > Channels > Slack** and, at the top of the **General** tab, turn off **Respond in all channels**.
2. **Clear earlier overrides.** When a workspace or channel has its own **Enable Claude Tag** setting, that setting wins over the **Slack** page, so anything switched on during an earlier pilot keeps Claude active. On the **Channels** tab, open each such page and click **Use inherited setting** under the switch.
3. **Enable the approved channels.** For each one, open its page from the **Channels** tab and turn on **Enable Claude Tag in this channel**. Set the channel up first if the tab doesn't list it.
4. **Close direct messages.** Select **Edit** on the **Direct messages** row and turn off **Allow direct messages**. From then on, people reach Claude only in channels. This toggle is restricted to Owners.
5. **Block revealing channel names.** Return to **Claude's access > Channels > Slack**, open the **Advanced** tab, and under **Channels** add your workspace's naming patterns for clinical or patient channels to **Blocked channel patterns**, for example `*-patient-*`. Claude then neither reads nor responds in a matching channel, even when invited, except in some Enterprise Grid setups.